**Compaction firing too early with server-side web search**

A Claude agent that uses server-side web search tools may have its history summarized earlier than the real conversation length would justify. The cause is cache tokens, which add up across server-side sampling loops and can push the count over the threshold because of cached content. In November 2025, the Claude Cookbook reported this as a current limitation of SDK-based automatic context compaction, the `compaction_control` feature of `tool_runner` in the Anthropic Python SDK.